Priya runs desktop engineering at a logistics firm. Her bootstrap server, the HTTPS endpoint that hands Claude Desktop its configuration, expects a token that changes often, and she has been editing the managed profile by hand each time it rotates.

The `bootstrapHeadersHelper` key, a string available since Claude Desktop 1.32885.1, removes that chore. Priya sets it to the absolute path of an executable that prints the request headers as a JSON object:

```json
{"Authorization": "Bearer …"}
```

Claude Desktop calls the executable without passing any arguments and keeps using its output for a few minutes. Whatever the helper prints is merged on top of the static headers in `bootstrapHeaders`, and where both define the same header, the helper's value is the one sent. The key belongs in the MDM profile or the local configuration file.